**Is auditing Claude Tag settings just a reporting chore, or does it help with day-to-day problems too?**

It helps with both. A report of how Claude is configured in every channel is one of three typical reasons to audit with the Claude Tag API, a beta for Claude Enterprise organizations only. The second is debugging: when you can't explain Claude's behavior in one Slack channel, the audit shows which settings apply there and whether each comes from the channel, its workspace, or the organization-wide Slack defaults. The third is tracing access: when you need to know where access to a sensitive system is attached, the audit shows where each Bundle (a named set of access, such as connectors and repositories) is attached.